In the Brand Voice plugin's discovery workflow, the file `.claude/brand-voice-guidelines.md` holds the brand voice guidelines. It sits in the user's working folder, and the guidelines are saved there once the user approves them. The orientation message in the discover-brand skill, which Claude gives before searching, tells the user: "Nothing is written until that step."